**Q: A teammate told me some Zoom meeting UUIDs have to be URL-encoded twice. That sounds like a hack. Is it actually a thing?**

Your teammate is right. According to the REST API common-errors reference in the partner-built Zoom plugin for Claude, a meeting UUID that starts with `/` or contains `//` must be double-encoded before it goes into the request URL. You wrap the value in `encodeURIComponent` twice and then request the meetings endpoint with the result:

```javascript
// UUID starts with / or contains // → double-encode
const uuid = '/xyzAbC123==';
const encoded = encodeURIComponent(encodeURIComponent(uuid));
fetch(`https://api.zoom.us/v2/meetings/${encoded}`, { headers });
```

The same reference lists wrong UUID encoding among the causes of a 404 with code 300 and the message "Meeting not found."